An OAuth client written years ago for a seed-catalog shop has switches for several flows, response styles, and challenge methods. Before pointing it at Claude account login, the maintainer needs to know which positions to set.

The discovery document for signing in with Claude, a Beta Service whose parameters can change, answers with short lists:

| Field | Value |
| --- | --- |
| `grant_types_supported` | `authorization_code`, `refresh_token` |
| `response_types_supported` | `code` |
| `response_modes_supported` | `query` |
| `code_challenge_methods_supported` | `S256` |
| `authorization_response_iss_parameter_supported` | `true` |

The maintainer therefore sets the response type to `code`, the response mode to `query`, and the code challenge method to `S256`, since each is the only value listed. Of the two grant types, `refresh_token` matters only when the sign-in included the `offline_access` scope, because no refresh token is returned otherwise.